**Q: A coworker's import into Claude Desktop had four steps and mine only had three. Did I miss one? And do I have to complete them all?**

You missed nothing. The **Import from Claude** wizard in Claude Desktop on third-party (3P) has three steps: **Chats** covers your claude.ai export, **Claude & Code** covers local sessions on this machine, and **Review** comes third. You can skip any step you don't need, for example **Chats** if you only want local sessions.

The fourth step, **Duplicates**, is conditional. It appears after the import only when an imported project has the same name as a project you already have, which explains why your coworker saw it and you didn't.